**Q: I've always evaluated agents by having a model read the conversation log. Isn't that the best signal for my Claude coding agent too?**

No. Grading the transcript, asking "did it say the right things", is the weakest eval signal for agents. Use it only for process guardrails, such as whether the agent asked before deleting something or avoided leaking a secret.

The primary grader should be a programmatic check on the end state: tests pass, the diff applies, expected files exist. A judge model, meaning a model call that assesses output quality, still has a role, but a narrow one. Reserve it for taste dimensions that a code check can't see, such as readability, minimality and the quality of the PR description.